Before paying for a full eval pass on a unit-conversion helper for a chemistry homework site, the developer opens a handful of Claude API outputs that the grader scored as wrong. Three of the ten read turn out to be perfectly good answers.

This read is a spot-check of the failures, and it should happen before any full pass. The threshold is roughly one in ten: when more than that share of the failed outputs look like mistakes by the grader, the grader gets fixed first. Three in ten is well past the line.

Skipping the fix distorts the comparison between variants, which are the prompts, models or configurations being tested. Part of the score would then reflect which variant happens to fit the grader's blind spots. The developer repairs the scoring and only afterwards launches the full run.